A developer maintains an open-source chat interface for Claude and adds titles to the display of Claude's reasoning. One adopter reports that every request now fails with a 400 error. That adopter's organization has HIPAA readiness, an Anthropic data handling arrangement, enabled.

The cause is thinking titles, the beta option set on `/v1/messages` with `display: "titles"`. Thinking titles are eligible for zero data retention (ZDR, Legacy and Enterprise Frontier Safeguards) but not for HIPAA readiness. A request from a HIPAA-enabled organization returns a 400 error when it sends this beta header value:

```
thinking-display-titles-2026-12-01
```

Sending the header is what triggers the error, so the interface should leave out the header along with `display: "titles"` for such organizations. Reasoning itself can stay on: thinking (`/v1/messages` with `thinking`) and adaptive thinking are eligible for both ZDR and HIPAA readiness.